**I saw devextreme-chat in the Dx Devextreme plugin and assumed it's a way to chat with DevExpress support. Is that what it is?**

That isn't its purpose. The devextreme-chat skill helps developers use a component: the DevExtreme Chat component, identified as dxChat. It belongs to Dx Devextreme, a Claude marketplace plugin made by DevExpress, and it is meant for questions on topics such as Chat configuration, rendering messages and managing users. If you were working with dxChat in your own app and had a question about how to render messages, this skill would be the relevant one. It covers the Chat component in Angular, React, Vue, jQuery and ASP.NET Core Controls.